A veterinary clinic chain drafts visit summaries with Claude Managed Agents, calling the beta endpoints over plain HTTP from a scheduling backend. On busy afternoons some calls are refused, and the backend logs only "request failed", so nobody can tell a traffic problem from a bug.

The response identifies the cause. When a client exceeds a Managed Agents rate limit, the API answers with HTTP status `429` and the standard Anthropic API error envelope, whose inner `error.type` is `rate_limit_error`:

```json
{
  "type": "error",
  "error": {
    "type": "rate_limit_error",
    "message": "Description of what went wrong"
  },
  "request_id": "req_011CRv1W3XQ8XpFikNYG7RnE"
}
```

The same response carries a `retry-after` header, which gives the number of seconds to wait before retrying. The backend can log the status, the error type and the `request_id`, pause for the seconds in `retry-after`, and then send the request again.